An engineer is writing a helper that pauses between checks, measures how long the work took and logs the result. He knows that some users compile for WebAssembly (wasm), and he wants the clock to work for them too.

The CLAUDE.md of anthropics/anthropic-sdk-rust, the Anthropic Rust SDK, names where each piece comes from in hand-written code. Time comes from `crate::time`, which also works on wasm. Waits come from the client's `AsyncSleep`, so his pause between checks goes through that.

His log line has two rules to meet. A log event names one of the targets in `src/lib.md`, so he picks a target from that file. A duration is a number in a field that ends in `_ms`, so he records the elapsed time as a number and gives the field that suffix.